`eligibility_lists.download` in Anthropic's Python SDK fetches the CSV for one version of the zero data retention (ZDR) eligibility list, which companies use to check whether their customers qualify for ZDR. It works only on the Claude API, under the `platform-efs-attestation-2026-11-05` beta that the SDK sends. Pass the version's `id`, then save the result:

```python
client = anthropic.Anthropic()

file = client.beta.user_profiles.eligibility_lists.download(
    "elst_011CZkZEw1jJdr7oATSiWoB2"
)

file.write_to_file("eligibility_list.csv")
```

Compare the saved file's size and SHA-256 hash with `size_bytes` and `sha256` from the response that listed the version. A mismatch in either one means downloading the whole file again before using it.